Revenue from a customer contract is recognized as or when its performance obligations are satisfied. Getting there means identifying the distinct obligations in each contract, working out the transaction price with any variable consideration included, and allocating the price across the obligations. Detail should be kept at the contract level to support audits. Anthropic's finance plugin lists these points in its `journal-entry-prep` skill, which directs preparers to the ASC 606 five-step framework for contracts with customers.